**An opt-in tool list for a narrow job**

Consider an agent whose only tool use is fetching help center pages. Under the secure setup for Claude Managed Agents (beta), it should hold `web_fetch` and none of the tools its job never calls for. The way to get there is to turn the toolset's default off and then enable each required tool. The switch for that first step is `default_config.enabled` on the agent toolset, given the value `false`.